The head of an analytics team at a retail chain is scoping three chat projects: connecting Zoom to the company's business system, letting staff create and edit tasks from chat, and connecting chat to data kept in Snowflake. She wants to know which of Zoom's examples match and how demanding they are.

All three fall in the top tier of the Team Chat samples reference that ships with the Zoom plugin for Claude in Anthropic's `knowledge-work-plugins` repository. The reference rates exactly three of its 10 Node.js samples Advanced. `zoom-erp-chatbot-sample` is listed for enterprise integration (ERP stands for Enterprise Resource Planning). `task-manager-sample` is a full CRUD application, meaning it creates, reads, updates and deletes records. `zoom-teams-chat-snowflake-sample` covers Snowflake data integration. Each of her projects has a matching sample, and each carries the highest complexity rating in the table.